Ravi supports the chat setup at a regional furniture retailer. His tool already stores a user ID together with each channel ID, and he wants to view, add and remove people in those Zoom chat channels through paths that contain both.

The Chat Channels (Account-level) tag of the Zoom Team Chat API has such paths. The Zoom plugin's Team Chat reference in anthropics/knowledge-work-plugins lists them:

```
GET    /chat/users/{userId}/channels/{channelId}/members
POST   /chat/users/{userId}/channels/{channelId}/members
DELETE /chat/users/{userId}/channels/{channelId}/members
DELETE /chat/users/{userId}/channels/{channelId}/members/{identifier}
```

GET lists channel members (`listChannelMembers`), and POST invites them (`inviteChannelMembers`). There are two ways to remove people. DELETE on the `members` path batch removes members from a user's channel (`batchRemoveUserChannelMembers`), and DELETE with an `{identifier}` added to the path removes a single member (`removeAChannelMember`).